A touring musician uses Claude on his iPhone every day but has forgotten which address he registered with. He wants to log in on a borrowed laptop and needs that address first.

Because he is still logged in to Claude for iOS, the app can show it. He opens Claude for iOS, opens the side menu, taps the gear or his initials at the bottom, and looks for his email address under Settings.

This is useful if he signed up with Apple's Hide My Email, since the account then uses an @privaterelay.appleid.com address. Whatever address he finds is the one to enter on the laptop, because the same email address reaches the same Claude account on another device.